GA4 Skills is a plugin listed in the Claude marketplace on claude.com. Its maker is Surendran B, and the listing carries the "Anthropic verified" label. The plugin provides 11 skills for AI agents, all of them concerned with Google Analytics 4, the product abbreviated as GA4 in the plugin's name.